`session.status_idle` and `session.status_terminated` are the two events that end a loop reading a Claude Managed Agents session's event stream. Termination always ends it. Idle ends it with one exception, a `stop_reason.type` of `requires_action`, which means that the session has paused for a tool call. In Python, where `stream` comes from `client.beta.sessions.events.stream(session_id)`:

```python
for event in stream:
    match event.type:
        case "session.status_idle":
            if event.stop_reason.type != "requires_action":
                break
        case "session.status_terminated":
            break
```